Tide and swell forecasts at a surf school are worth asking Claude about for one day only. The Go developer knows the lifetime should be 86,400 seconds but isn't sure how that number goes into the upload request.

In the Claude API Go SDK (1.65.0 or later, no beta header), the Files API field `ExpiresInSeconds` receives its integer through `anthropic.Int`:

```go
report, err := os.Open("report.pdf")
if err != nil {
    log.Fatal(err)
}
defer report.Close()

temporary, err := client.Files.Upload(ctx, anthropic.FileUploadParams{
    File:             anthropic.File(report, "report.pdf", "application/pdf"),
    ExpiresInSeconds: anthropic.Int(86400),
})
if err != nil {
    log.Fatal(err)
}
fmt.Println(temporary.ID, temporary.ExpiresAt)
```

The PDF expires 86,400 seconds after the upload, and the last line prints its ID and expiry time. The value must lie between 3,600 and 7,776,000 and can't be changed later. A message referencing the expired file fails, and expiry isn't a guaranteed-deletion control.